Escalation triggers identify what requires human review before an AI agent proceeds. Anthropic's "Zero Trust for AI Agents" guide gives high-value transactions, access to sensitive data categories and communications with external parties as actions that might all require approval. It advises defining thresholds that balance security against operational efficiency. Claude Code natively supports escalation triggers in two ways: through the "ask" parameter in settings.json and through hooks.